**Person, rule or refusal: deciding on a paused call**

Who decides whether a paused tool call goes ahead in Claude Managed Agents? The developer has two accepted ways under the `managed-agents-2026-04-01` beta: put the question to a person, or apply a rule of their own. An unattended run should refuse the call, and a blanket yes to all paused calls should never be sent. Once made, the decision travels over raw HTTP in a `user.tool_confirmation` event, whose `result` field holds either `allow` or `deny`.